**Q: The agents-md mod in Claude Code runs on hooks, so setting `disableAllHooks` ought to switch it off. Am I missing something?**

You are: no hooks setting or CLI mode turns that plugin off. `disableAllHooks`, `allowManagedHooksOnly` and `--bare` govern settings hooks and installed plugins. The agents-md plugin, which reads `AGENTS.md` files as project instructions, is built into Claude Code, and built-ins are outside their reach.

To turn it off, open `/plugin`, which lists agents-md among the built-ins and lets a person disable it. With the plugin off, the Claude Code engine reads `CLAUDE.md` alone.